A hotel chain lets Claude write code that loops over properties and fetches occupancy through the chain's own function. The response shows a code execution call with no result beside a function call, and an engineer concludes that the script has not begun. With programmatic tool calling on the Claude API, where code inside the `code_execution` tool calls your tools, that reading is wrong. A waiting server tool has not started; this code has started and is paused until your `tool_result` blocks resume it.

The `caller` field on the client `tool_use` block reveals the case, because it names the `code_execution` block that made the call. The follow-up user message is the same either way, holding only `tool_result` blocks, but here the request must also pass back the `id` from the response's `container` field.